**Q: We're rewriting from COBOL to Java with behavior unchanged. I assume our existing test suite is the main proof of correctness, same as with a version bump?**

That holds for a version bump but usually not for your case. Anthropic's guide "How to prepare for AI-driven code modernization projects" (September 2026) calls a same-stack version bump an uplift. There, parity is checked against the original codebase, and the original test suite can be the core of the certificate, the conditions every change must meet. A cross-stack rewrite with fixed behavior is a transform. Parity is still against the original codebase, but the original test suite rarely runs on the new stack. Replay of production traffic, differential testing between old and new, and a prod-parallel deployment do most of the work instead.